**An identity provider that accepts only `localhost`**

Some identity providers allow nothing but `localhost` as the host of a registered redirect URI. That clashes with Claude Desktop's default during PKCE sign-in to a bootstrap server (the HTTPS endpoint that delivers a user's configuration), where the callback the app sends is `http://127.0.0.1:<port>/callback`. Providers without this limit should simply have the `127.0.0.1` form registered. For a `localhost`-only provider, the admin registers `http://localhost/callback`, or `http://localhost:<port>/callback` when a redirect port has been configured, and gives the `redirectHost` field of `bootstrapOidc` the value `localhost`.